**Q: What's the story with the 742 Jira tickets at Anthropic?**

Those 742 Jira tickets were the full intake backlog of Anthropic's legal team, meaning the queue of requests sent to the department. According to Anthropic's guide "How teams at Anthropic use Claude Cowork," the team pointed Claude at all of them and asked what the work actually looked like.

The guide says the analysis reshaped how the team structures intake. It addressed which categories of request can be templated, which need a human from the start, and where the queue was backing up and why.